When one person seems to appear more than once among GoHighLevel contacts, it helps to know why the records look alike and which one should stay. MakeBox AI's Claude plugin Contact Manager for GoHighLevel provides that explanation along with a suggestion for the record to keep, then tags the remaining ones once the step is approved. The skill that does this is `find-duplicates`.